Capturing what the user intends to collect, before the GraphQL mutation `triggerCommit` starts a Tres Finance data collection run, is the stated purpose of one skill in the TRES Finance plugin for Claude Code. For that reason Claude is instructed to take the steps in their given order and to keep the selection questions, which cover the collection mode and the choice of wallets. This rule heads the process overview of tres-data-collection-commit.